**One approval, traced from click to stored tokens**

Dana has the Billing role in a Claude organization and wants it to pay for the Claude API requests that a vendor's app makes for her company. The vendor uses Linked billing, a feature of the Claude Platform OAuth beta, and its app is live.

1. Dana opens the vendor's integrations page and clicks **Link your Claude organization**, a button that the vendor built from ready-to-copy HTML, colors and logo. Her browser passes the click to the vendor's back end.
2. The back end generates a `state` value and a PKCE code verifier. The verifier is a random secret that proves this back end began the approval. Both are saved on the back end against Dana's browser session and her company's record.
3. The back end POSTs a pushed authorization request to `https://auth.claude.com/v1/oauth/par`. The approval's details go from the back end and not through the browser. The response contains a `request_uri`.
4. Dana's browser is redirected to `https://auth.claude.com/oauth/authorize`, with `client_id` and that `request_uri` in the query. The `request_uri` works once and expires in 10 minutes. If Dana clicked the button a second time, the back end would send a new pushed request.
5. She signs in to Claude and sees only the organizations of her account. She selects one and approves, which makes it the organization that pays.
6. `auth.claude.com` redirects her browser back with a code, and the browser carries the code to the vendor's back end.
7. After checking `state` and `iss`, the back end sends the code to `auth.claude.com` in the code exchange. It receives the connection ID and OAuth tokens and stores them.